An application built to read ordinary webpages through the Claude API may expect around 2,500 tokens per fetch, then meet a link that leads to a PDF fifty times that size. Since fetched content is paid for at standard token rates once it enters the context, one such surprise can be costly. The web fetch tool offers a safeguard: set `max_content_tokens` to a limit that suits what the application does and what it can spend.